Handing a turn to a different model generally means that turn proceeds without the reasoning Claude Fable 5.2 or Claude Mythos 5.2 built up. The Claude API removes their thinking blocks for such turns, whether the switch was a routing choice or a retry on one of the permitted fallback targets of Claude Fable 5.2. Apart from a switch between the two models, one destination escapes the drop: Claude Opus 5.6.